Some web tasks can only be done from a signed-in session, such as working inside an account portal or another authenticated website. TinyFish, a web toolkit plugin in the Claude marketplace, automates sites where the user is logged in by drawing on TinyFish Browser Context Profiles and Vault credentials. Among the plugin's eight components, the one for this job is tinyfish-authenticated.